**Resumption error codes in token counting**

Five `resumption_` codes can come back from the Claude API's beta `POST /v1/messages/count_tokens` endpoint, which accepts a `resumption` parameter so that you can count a request continuing a paused turn. Four use HTTP status 400: `resumption_request_changed`, `resumption_token_invalid`, `resumption_token_required` and `resumption_token_unusable`. The remaining one, `resumption_token_check_unavailable`, uses HTTP status 529. Each appears as the value of `error.details.error_code` in the response body.